**Cognito Forms connector for Claude: I need to be an admin in our Cognito Forms org to set it up, right?**

Yes. Setting up the Cognito Forms connector for Claude requires Administrator access in your Cognito Forms organization. Its Claude marketplace listing also states that it is available on Pro, Team, and Enterprise plans. Both conditions apply, so check that you have one of those plans and that the person doing the setup holds Administrator access in Cognito Forms. The connector lets you create forms and manage your form data without leaving Claude, including querying submissions, pulling files and documents, and making entry changes.